**Exercise research in the Claude desktop app**

Looking up exercises online often means piecing advice together from many websites. The Claude desktop app offers another route. Claude researches exercises for a particular need, such as physical therapy, general fitness, injury recovery or flexibility, and saves a structured routine directly to Apple Notes. The result is one organized program that can be consulted during a workout.

Two capabilities are involved, and only one of them is mandatory. The required one is the Notes connector, named "Read and Write Apple Notes". It is a desktop extension: it runs in the Claude desktop app on a Mac, where Claude reads and writes the Apple Notes app on that computer. The optional one is Web Search. With Web Search turned on, Claude can browse online for recent information, including current exercise guidance and physical therapy best practices.

The research can go beyond a list of movements. Once a routine exists, a follow-up prompt can ask Claude about the biomechanics of an injury. Claude can explain which structures are involved and show which part of the problem each exercise in the routine targets. Someone with patellar tendinitis, for example, could ask what is damaged, what mechanical problem causes the pain, and how each exercise addresses it.

None of this research replaces medical advice. A routine should go to a doctor or physical therapist before the user starts it, especially when it concerns injury recovery or pain management. That professional can confirm the exercises fit the specific condition, suggest modifications and identify movements to avoid. Claude's work is a starting point for discussion with the healthcare team.